**Q: Jobber plugin for Claude: how many tools, and what kinds?**

The Jobber plugin's Claude marketplace listing shows 20 tools. Sorted by the verb that begins each name, they fall into four groups. Three are create tools, such as `create_client`. Seven are get tools, such as `get_invoice`. Another seven are search tools, such as `search_jobs`. The remaining three are update tools, such as `update_request`. That makes 14 tools whose names begin with get or search and 6 whose names begin with create or update, for the total of 20.